**`code_execution_20260521` with tools written for `code_execution_20260120`**

`code_execution_20260521` is a code execution tool version on the Claude API, and a request that uses it satisfies any tool listing `"code_execution_20260120"` in `allowed_callers`, the field naming which contexts can call a tool. The opposite pairing works too: a request on `code_execution_20260120` satisfies a tool that lists `"code_execution_20260521"`. For programmatic tool calling, both caller strings are accepted and treated as interchangeable, so either of these lines works with either tool version:

```json
"allowed_callers": ["code_execution_20260120"]
"allowed_callers": ["code_execution_20260521"]
```